# Troubleshooting: an Opus advisor stops working after a move from Fable 5 to Fable 5.1

**Symptom.** A research pipeline uses the Claude advisor tool (beta) on the Messages API. It ran with Claude Fable 5 as executor, the model doing the task, and Claude Opus 5.5 as advisor, the model consulted for guidance. After the executor changes to Claude Fable 5.1, requests return `400 invalid_request_error`, and the error names the two models. The relevant request fields are:

```json
{
  "model": "claude-fable-5-1",
  "tools": [
    {"type": "advisor_20260301", "name": "advisor", "model": "claude-opus-5-5"}
  ]
}
```

**Cause.** The outer `model` selects the executor and the `model` inside the tool selects the advisor. The API requires the two to be a valid pair.

The old pair was valid. Fable 5, Mythos 5, Opus 5.5 and Opus 5 executors accept the nine advisors that Opus 5.6 accepts: Mythos and Fable 5.2, 5.1 and 5, along with Opus 5.6, 5.5 and 5.

Fable 5.1 and Mythos 5.1 executors are stricter. Their only advisors are `claude-mythos-5-2`, `claude-fable-5-2`, `claude-mythos-5-1` and `claude-fable-5-1`.

**What will not help.** Switching the advisor to Opus 5.6 produces the same error, since no Opus, Sonnet or Haiku model can advise a Fable 5.1 or Mythos 5.1 executor.

**Fix.** Set the tool's `model` to one of the four accepted IDs. If the executor may change again, `claude-fable-5-2` or `claude-mythos-5-2` stays valid. Every executor in the compatibility list accepts both, and a Fable 5.2 or Mythos 5.2 executor accepts nothing else.